The "Auto model" Analytics page reports on the model router in unified Claude (beta, Enterprise plan). Adoption shows the share of members who use Auto and the share of their chats on it, week by week. Model mix shows the share of chats on Opus, Sonnet, Haiku, and other models compared with the 30 days before Auto, plus which models Auto picked and which members picked. Cost shows how usage and spend per member have changed since Auto was turned on. Member feedback summarizes an optional survey that admins can send to end users. Some organizations don't have this page.